Each morning, Imani, a support team lead on a Team plan, pastes the same stack of product manuals into a new Claude chat, and the manuals fill much of the available space before she asks a single question. Projects in Claude fit her need. The context window is the amount of content, counted in tokens, that Claude can hold in a conversation. Projects use retrieval-augmented generation (RAG), an approach in which only the relevant content is loaded into the context window. That lets Claude work with larger amounts of information while leaving more of the window free. Imani can move her manuals into a project and ask her questions there. On paid Claude plans, using projects effectively is one of the recommended ways to make the most of the available context space.